**How should I declare the variable that feeds a vault credential's token?**

*Beginner question. I'm setting up an `anthropic_beta_vault_credential` with the Anthropic Terraform provider and see arguments ending in `_wo`. What does that mean, and does my variable need anything special?*

Those are write-only arguments. In the Anthropic Terraform provider (in beta), the secret arguments of `anthropic_beta_vault_credential`, such as `token_wo` and `secret_value_wo`, are sent to the API and never stored in state or plans. Declare any variable that supplies one with `ephemeral = true`:

```hcl
variable "mcp_token" {
  ephemeral = true
}
```

Inside the credential resource, you would then set `token_wo = var.mcp_token`. Marking a value as sensitive is a different mechanism: it hides a value from plan output while leaving it in state.